**`thinking.block_binding.prefix_mismatch_behavior`: values and header**

`thinking.block_binding.prefix_mismatch_behavior` decides how the Claude API treats a thinking block that fails the history-editing check, meaning its system prompt, tools or earlier messages have changed. With `"error"`, the request fails. Resending with `"drop_block"` gets past the "bound to a different conversation" 400, though not past a tampered signature. The field is in beta and needs this header:

```
anthropic-beta: thinking-binding-controls-2026-08-01
```

Omitting the header produces a separate 400 that ends `block_binding: Extra inputs are not permitted`.